**A draft under revision should not be paraphrased away**

An editing tool has just returned a paragraph, and the user replies "tighten the second sentence." If automatic summarization starts at that moment, the paragraph's exact text still has to be available. With threshold compaction on the Claude Messages API (beta), this calls for the keep-recent-turns pattern: put `"pause_after_compaction": True` in the `compact_20260112` edit, then place the latest turns after the returned `compaction` block, which holds the summary. Where a condensed account is enough, the simpler approach applies. The app leaves that field out, appends each response and does no list rebuilding.